**`CMA_PRICING__SESSION_RUNTIME_PER_HOUR`**

This is the environment variable for `pricing.session_runtime_per_hour`, a setting of the self-hosted Claude Managed Agents server. It puts a price, in US dollars, on each hour that a session runs, and the server uses that price when computing the session's cost for session budgets. The default is `"0"`. Like every price in the settings file, the value is written inside quotes.